Tokens are the smallest individual units of a language model. A token can correspond to a word, a subword, a character, or, in the case of Unicode, even a byte. For Claude there is no single number of characters per token, because the figure depends on which model is in use and on the language of the text.